**Half of us are in Claude Code all day and the rest use other assistants. If I save something through KoalaFix in one of them, will my colleague's tool see it?**

It can. KoalaFix is a shared memory for software teams, and it works by having Claude, Claude Code and the team's other AI assistants all connect to the same hosted server over MCP (the protocol through which the assistants reach the connector's tools). Since every assistant talks to that one server, a note saved from one of them can be recalled from another. A team rule recorded during a Claude Code session, for instance, can be recalled later by a colleague working in Claude or in another connected assistant.